A second-hand furniture marketplace uses Rust and Claude to draft listings. The code already handles PDF catalogs, and now sellers are adding photos of their chairs and tables. The developer is about to copy the PDF code unchanged and wonders whether a photo is attached the same way.

The upload step still goes through the Files API, `client.files().upload(upload)`, but the content block that points to the file differs. In the Anthropic Rust SDK, `DocumentBlockParam::from_file_id` is for documents such as PDFs. An uploaded image is referred to with `ImageBlockParam::from_file_id`.

```rust
let file = client.files().upload(upload).await?;

let question = MessageParam::user([
    ImageBlockParam::from_file_id(&file.id).into(),
    ContentBlockParam::text("Write a listing for this chair."),
]);
```

Here `upload` is an `anthropic::Upload` holding the photo. A marketplace that handles both catalogs and photos picks the block type according to the kind of file.